At a marketing firm, the engineers received the company's Claude Code plugins without trouble, but the copywriters did not. Nadia, the administrator, keeps the plugin catalog in a private git repository, and the copywriters have no accounts on the git host.

Repository access is the place to look. When a Claude Code marketplace, meaning a catalog of plugins, is a private git repository, each user needs read access to it. The clone of a git-based marketplace runs with git on the user's own machine. It relies on stored credentials and shows no prompts, so Claude Code will not stop to ask a copywriter for a username or password.

Nadia should confirm that each user with an account has read access and stored git credentials on their machine. For users without git-host accounts, such as her copywriters, she should use a seed instead of the git clone.